The report generator Lena wrote for her research lab works and has passed review, but it has four levels of nested conditions and a clever one-liner she can barely read herself. She wants it cleaner without changing what it outputs.

The `code-simplifier` agent in the PR Review Toolkit plugin is meant for code that works but feels complex, as well as for use after writing or modifying code and after passing code review. It analyzes clarity and readability, unnecessary complexity and nesting, redundant code and abstractions, consistency with project standards, and overly compact or clever code. According to the plugin's README, it preserves functionality while improving code structure and maintainability. Lena can trigger it with:

```
"Simplify this code"
"Make this clearer"
"Refine this implementation"
```